Claude Models on Google Cloud (Google managed) gives developers a way to call Claude through Google Cloud's Agent Platform. Google is the operator, and the service runs as part of Agent Platform. It is not the only route to Claude on Google Cloud, since Google Cloud has two Claude offerings and this is one of them. Calls can be made with the Anthropic SDK or written directly as cURL requests.